`request_time`, `source`, `id` and `schema_version` are descriptive fields of a Transcript, the readable JSON copy of a Safety Case message in Enterprise Frontier Safeguards (beta). In that order, they give when Anthropic recorded the message, where the message came from, the message ID and the format's version. Two more fields identify the sender: `organization_uuid` and `workspace_uuid`. The second holds the workspace's UUID, not its `wrkspc_` ID, and is `null` if the message names no workspace.